A chess training site wants Claude Opus 4.6 to weigh several candidate moves before returning a verdict as strict JSON. Fearing that a forced format would also squeeze the model's deliberation, the developer makes two calls: one for free-form analysis and a second to convert it to JSON.

That fear doesn't hold on Claude Opus 4.6. Structured outputs enforce a schema through a compiled grammar, and on Claude Mythos Preview and models numbered 5.5 or lower, the grammar's state resets between sections of the response. Thinking, Claude's reasoning ahead of its answer, therefore stays free of the schema. The site can use thinking and its verdict schema together in a single Claude API request: the candidate moves get explored without the JSON constraint, and the schema governs the answer that the site parses.